Top Call is the first part of the note template in the morning-note skill from Anthropic's anthropics/financial-services repository. It is a headline stating "the one thing PMs need to hear", PMs being portfolio managers. Below the headline come 2-3 sentences on the key development and why it matters, and then the stock impact, which covers the price target and whether the rating is reiterated or changed.